An agency producer has just set up Snap's AR assistant in Claude for the first time, and a permission dialog has appeared. He wants to know whether to accept it and whether it will come back every morning.

The Claude marketplace listing for the Lens Studio extension, which helps build, debug and generate Lenses for Snapchat and Spectacles, answers this in its setup notes. Lens Studio should be open while he uses the extension. On first use, he accepts the authentication permission prompt. That step is needed only once: the listing says "You won't need to do this again in subsequent sessions." The listing separately notes that Lens Studio 5.15 or later must be launched before installing, because the extension needs an active session to connect properly.